The QuickDesign UGC video pipeline warns against a "still life" reference image for the closer segment of a talking-avatar video. If the reference already shows the subject in the final pose, such as lying down, fully relaxed, hands at sides, Seedance 2.0 reference-to-video has nowhere to go and produces 11 seconds of frozen output. The pipeline document says that action-loaded references, with the subject mid-gesture, plus motion-verb action lines give the closer life.